`pause_turn` is a value of `stop_reason`, the Claude Messages API field that explains why generation ended. It occurs when a server-tool loop has reached its iteration limit. To let Claude carry on, the application sends the assistant content from that response back in another request. Requests with Resumable Messages enabled, a beta feature, follow the Resumable Messages handling for `pause_turn` rather than this step.